Shared enforcement risk arises whenever many customers send Claude API traffic through one organization. Each request is tied by Anthropic to the calling organization, which means that what one customer does through your product can get the entire organization restricted or banned. Narrowing that outcome so that it can fall on the one customer's profile, not on your organization as a whole, is the problem that user profiles were built to solve.